A high school chemistry teacher, Marcus, was building a term's worth of quizzes with Claude and kept a tally on a sticky note, trying to guess how much more he could do before being stopped.

Claude's usage limit warnings give him that signal directly. They appear when he is getting close to any of his plan's limits, with the wording "Approaching session limit" or "Approaching weekly limit." The first concerns the five-hour session limit, which applies to all but verified Ultra accounts, and the second concerns a weekly limit.

When the percentage is available, Claude replaces that wording with the share already consumed, for example "You've used X% of your weekly limit." Marcus can read either form as advance notice: the limit is near but has not been reached yet.